Budgeting for US-only inference means multiplying the standard estimate by 1.1, so a $500 monthly forecast grows to $550. On Claude Platform on AWS, that multiplier covers Claude 4.6 and later models, and it is triggered by choosing `inference_geo: "us"`. A team that leaves the parameter alone gets its default, `inference_geo: "global"`, and pays standard pricing with no multiplier for geography.